A ticket in the backlog of a subway-directions chatbot reads "move the Claude bucket to the new KMS key." The bucket is Amazon S3 customer-owned storage for Enterprise Frontier Safeguards (beta), and the team deployed it from Anthropic's CloudFormation template. The assignee estimates an hour for changing one value and redeploying.

That estimate rests on an option the template doesn't provide. Anthropic's CloudFormation template and Terraform file set the IAM roles up for one key, and neither has a supported way to use another key. The procedure for switching keys, which runs from deleting the External Storage to registering and activating the bucket again, is for IAM roles you created with your own tooling.

Changing the bucket's default key anyway has a cost: if no workspace uses the bucket yet, Anthropic checks it again at attach and refuses it.